A direct message (DM) with Claude in Slack works differently from Claude Tag in a channel. The DM runs on the user's own claude.ai seat and is subject to that user's limits, without the channel's setup. Anthropic's On-Call Kit flags this as a gotcha and advises doing on-call work in the channel, since the connections and the audit trail live there.